**I set the `auto` permission policy on my Claude Managed Agents toolset, so nothing should ever wait on me. Why is a tool call stuck?**

The `auto` policy can still pause a call. Check the `evaluated_permission` field on the `agent.tool_use` or `agent.mcp_tool_use` event in the session stream. A value of `"ask"` means the call is paused until your client decides. That happens in two cases: under the `always_ask` policy, and under `auto` when no determination was made for the call.

An event loop for an `auto` agent therefore needs a branch for it too. In the TypeScript SDK, on a stream from `client.beta.sessions.events.stream`:

```typescript
case "agent.tool_use":
case "agent.mcp_tool_use":
  if (event.evaluated_permission === "ask") {
    // paused: send a user.tool_confirmation
  }
  break;
```

The `user.tool_confirmation` event carries your `allow` or `deny`.